# Failing versus Disabled in the Claude Console's Delivery column

Each OpenTelemetry destination (an OTLP/HTTP endpoint that receives spans from the Claude API) has a state in the **Delivery** column of the Console's OpenTelemetry settings page. Two of the four states signal that spans may not be arriving, and they mean different things.

| | **Failing** | **Disabled** |
| --- | --- | --- |
| Meaning | The last delivery failed | The destination doesn't receive spans |
| Hover shows | The error | The reason |
| Example status behind it | `408`, `429`, `5xx` | `3xx` redirect |
| What the API does | Retries these statuses later, a limited number of times | Drops the destination's spans |

The remaining states are **Healthy**, for a last delivery that succeeded, and **No data**, for a destination to which the API hasn't tried to deliver yet. Any state can be up to a minute late.

One group of error statuses leads to an immediate second attempt. When the endpoint returns `400`, `406`, `415` or `422` to a gzip-compressed request, the API sends the same spans again right away without compression.

**Failing** can describe a problem that is already solved. Because it reports the last delivery, a destination that you just enabled again can keep the label and the old error until the next delivery takes place.

To act on either state, open https://platform.claude.com/settings/opentelemetry with the **Workspace** filter on **All** and click the destination. Correct its settings and click **Save**. A disabled destination also needs **Enable**. **Disable** is on the same page, and **Delete** is in the **More actions** menu.